Step one of background compaction, the Claude API beta in which a summary is requested while the conversation goes on, has a bookkeeping part. The compaction request carries the history exactly as it stands at that moment, and the application notes how many messages went into it. That count matters because turns are added between sending the request and using its result. When the summary is later swapped in, the recorded number marks where the summarized messages end, so the newer turns are left where they are.